**Decision guide: what should an on-call Claude be allowed to fix?**

Sachin Malhotra of Anthropic's Continuous Integration team wrote on August 18, 2026 that whether Claude should fix incidents, as well as escalate and troubleshoot them, will vary from team to team. His team, which runs Claude Tag in Slack as its on-call first responder for CI/CD failures, matches the response to the situation.

**The change is behind a feature flag.** Most of the team's deployments are. Malhotra built a separate agent in Claude Code, running with his own permissions, that can deploy progressively behind each flag. In the first rollout stage, Claude usually manages canary traffic, watches for issues and automatically ramps a given flag up or down.

**The incident needs a fix merged.** This is the most frequent of the paths that Claude Tag helps with. Claude supplies a pull request (PR), and the on-call engineer reviews, merges and deploys it.

**Part of the Kubernetes cluster is involved.** Claude tells the team if certain sections need to be drained or cordoned off.

**Demand has surged.** Claude gives instructions for scaling up some of the infrastructure. Malhotra called this case rare but very helpful.

**The diagnosis looks wrong.** Malhotra acknowledged that the on-call Claude doesn't always get it right the first time, even with its tools and context, and that human intuition and experience matter. Claude Tag supports "multi-player mode," in which the engineer or Claude can steer the investigation or add a hypothesis in real time.

Once a fix is in, Claude confirms the result with many of the MCP Connectors and tools from its investigation. The standing instructions in oncall.md direct it to write a post-mortem to lessons.md, the incident log, and for the handoff SITREP (situation report).